`initial_k` sets how many candidates `retrieve_advanced` requests from the vector database before Claude re-ranks them, and it defaults to 20 in the Python code of the Claude Cookbook's retrieval augmented generation (RAG) guide (July 2024). In the recorded Level 3 run, the search often delivered fewer than that: counts such as 18, 9, 4 and 2 were printed. A re-ranking step therefore cannot assume that it receives a full candidate set.

```python
initial_results = db.search(query, k=initial_k)
reranked_results = rerank_results(query, initial_results, k=k)
```